Users of Anthropic's marketing plugin (in the GitHub repository anthropics/knowledge-work-plugins) are not limited to the MCP servers that come with it. Its workflows refer to tool categories, such as knowledge base or email marketing, and an MCP server for a different product in the same category will work as well. The specific servers that are set up in advance are pre-configured in the plugin's `.mcp.json`.